Step 1 of the MultiVI reference in the scvi-tools skill of Anthropic's bio-research plugin prepares the RNA modality of a MuData object `mdata`. It filters cells with `min_genes=200` and genes with `min_cells=3`, copies counts into `layers["counts"]`, selects 4,000 highly variable genes (HVGs) using the `seurat_v3` flavor, and subsets to them. The `batch_key="batch"` argument is for data with multiple batches.

```python
adata_rna = mdata.mod['rna'].copy()
sc.pp.filter_cells(adata_rna, min_genes=200)
sc.pp.filter_genes(adata_rna, min_cells=3)
adata_rna.layers["counts"] = adata_rna.X.copy()
sc.pp.highly_variable_genes(
    adata_rna,
    n_top_genes=4000,
    flavor="seurat_v3",
    layer="counts",
    batch_key="batch"  # If multiple batches
)
adata_rna = adata_rna[:, adata_rna.var['highly_variable']].copy()
```